**Q: If I botch a tool rule on the Claude Code command line, I assume it just gets swallowed silently. True?**

Not since Claude Code 2.1.326. That version added a startup warning that appears when a value passed to `--allowedTools`, `--disallowedTools` or `--tools` contains an entry that doesn't look like a complete rule. The check covers all three flags, and the warning shows up as Claude Code launches. If you see it, go back over the entries you gave those flags and find the one that is incomplete.